**Proxying Claude traffic from a Node.js support bot**

A customer-support bot runs on Node.js 22, and its developer wants outgoing Claude requests to pass through a local proxy on port 8888. He installed version 8 of the `undici` package, wired it into the Anthropic TypeScript SDK, and found that the setup doesn't work.

The package version is the cause. The SDK relies on the built-in `fetch`, and on Node.js 22 and 24 the `ProxyAgent` class from `undici` 8 is incompatible with it. Version 7 is the one to install:

```bash
npm install undici@7
```

He then creates a `ProxyAgent` with the proxy's URL and passes it as `dispatcher` inside `fetchOptions`, the client option that forwards custom settings to `fetch`:

```typescript
import * as undici from "undici";

const proxyAgent = new undici.ProxyAgent("http://localhost:8888");
const client = new Anthropic({
  fetchOptions: {
    dispatcher: proxyAgent
  }
});
```

This `dispatcher` form is the Node.js one; Bun and Deno each take a different option.